When a Claude Code plugin is stuck at an old version in the desktop app, came from a marketplace, and isn't on your claude.ai account, the fix happens in a terminal opened in the session's folder. A machine without the `claude` command needs Claude Code installed first. Look up the name and scopes, then update every scope separately:

```shell
claude plugin list
claude plugin update formatter@my-marketplace --scope project
```

Repeat `claude plugin update` for each scope the list shows, and begin a new desktop app session afterward so the new version loads.